# How to set up the Microsoft 365 connector for Claude Desktop v2.26454.0 in a third-party deployment

Claude Desktop v2.26454.0 (2026-10-06) changed sign-in and permissions for the Microsoft 365 connector in third-party (3P) deployments. These steps follow what that release introduced.

**1. Restore Teams chat search.** The release made Teams chat search depend on the `ChannelMessage.Read.All` permission. Without it, a search returned a message with a consent link. The fix had three parts:

1. Grant Entra admin consent.
2. Set the connector's Access (`scope`) to the permissions that it already uses plus `ChannelMessage.Read.All`.
3. Have users reconnect.

**2. Decide whether Windows users pick an account.** The new key `microsoftAuthDefaultAccount` defaulted to `disabled`. Setting it to `enabled` changed the Connect action on Windows: the connector signed in with the work account already signed in to Windows and showed no account picker.

```
microsoftAuthDefaultAccount: "enabled"
```

**3. Show users where to check their account.** The connector gained a line naming the signed-in account, together with a "Use a different account" button.

**4. Prepare people who share a computer login.** Where several people used the same login on one computer, the release gave each person their own sign-ins for built-in and OAuth connectors. Someone signing in after another person began with their connectors disconnected. The earlier person's sign-ins were not discarded; they were kept for the next time that person signed in. On such a computer, a disconnected connector after a change of person was the expected starting state.